Workspace geo is the data residency setting that controls where data is stored at rest and where endpoint processing, such as image transcoding and code execution, takes place. On Claude Platform on AWS it is not configurable. Claude Managed Agents sessions on that platform run with a workspace geo of `"us"`, which is also the only workspace geo currently available.